**The three expiring credentials of an MCP tunnel in Claude Enterprise**

An MCP tunnel in Claude Enterprise relies on the tunnel stack, the software you install with a tool such as Helm or Docker Compose. The stack holds three credentials that expire: a connect token, a server certificate, and a certificate authority (CA). When any one of them lapses, requests through the tunnel fail, so each date deserves its own reminder.

The connect token works the same way under every certificate option. Its expiry date appears on the tunnel's page in claude.ai, and you replace the token before that day arrives.

The server certificate and CA depend on the certificate option you chose:

- **Setup token.** Setup created the CA, and the tunnel's page shows when it expires. Replace that CA before the date. The server certificate's date is found in your install, and your task is to confirm that renewal runs.
- **Your own CA.** The tunnel's page lists the CA's date here too, but the replacement has to happen more than 90 days early. As with a setup token, the server certificate's date is in the install, and you check that renewal runs.
- **Your own server certificate.** You set the expiry dates of both the server certificate and the CA behind it. Renewing the certificate and replacing its CA are jobs you do yourself, and the daily renewal check for the other two options does not apply. Every install made with `kubectl apply` uses this option.

Whichever option applies, a complete calendar therefore has a connect token entry, a server certificate entry, and a CA entry. Only the last two differ in where the date comes from and what action it calls for.